Suppose a custodian connection returns a position but does not confirm its cost basis. A made-up figure is not an acceptable substitute: Claude is instructed to report that the number is unconfirmed. The same rule covers holdings and tax lots, and it is one of the out-of-scope items written into portfolio-rebalance-review, the skill that Anthropic's Claude for Financial Advisors plugin uses for reviewing client portfolios.